**The `tools` option of the session tool runner**

`tools` (Go: `Tools`) is how the session tool runner in Claude Managed Agents (beta) receives its tool list. The runner executes tool calls for one self-hosted session and is reached as `client.beta.sessions.events.tool_runner()` in Python, `client.beta.sessions.events.toolRunner()` in TypeScript and `client.Beta.Sessions.Events.NewToolRunner()` in Go. To build the list, set up an `AgentToolContext` yourself and pass it to `beta_agent_toolset_20260401(env)` (TypeScript: `betaAgentToolset20260401(ctx)`; Go: `agenttoolset.BetaAgentToolset20260401(env)`).